**Q: New to this. During onboarding in the Claude for Financial Advisors plugin, what happens if CAISey can't answer the sample question about interval funds?**

Then no example appears. Under the plugin's CAIS onboarding rules, if CAISey, CAIS's assistant, says its material doesn't cover the question, there is nothing to show. The example depends on CAIS IQ, which is CAIS's education content, because CAISey answers the interval fund question from it. The plugin's file `providers/cais/new-advisor-example.md` notes that CAISey has said its material didn't cover the question where CAIS held no CAIS IQ content.